Amina, an administrator at a refugee support charity, is preparing a board memo about the charity's Claude Team plan. She has copied plain-English answers about training, visibility and retention from Claude Academy's nonprofit tutorial on data handling and AI use policy, and she wonders whether the board can treat them as the binding terms.

They can't. Those answers summarize Anthropic's public documentation and aren't legal advice. Where the summary differs from the organization's agreement with Anthropic, the agreement governs. For most Team plans, that agreement is the Commercial Terms accepted at signup. Amina can still use the summary for what it's designed to do: each answer links to the public page behind it, so board members or legal counsel can check it themselves. Her memo should include those links and state that the charity's agreement with Anthropic takes precedence.